**`budget_tokens` has no place in a Claude Opus 5.6 request**

`budget_tokens` is the number that sets a thinking budget on models such as Claude Opus 4.6. Claude Opus 5.6 returns a 400 error for `thinking: {"type": "enabled", "budget_tokens": N}`. Effort levels, which control how much the model thinks, take its place. These Python SDK arguments to `client.messages.create` show the change:

```python
# Before
model="claude-opus-4-6",
thinking={"type": "enabled", "budget_tokens": 10000},

# After
model="claude-opus-5-6",
thinking={"type": "adaptive"},
output_config={"effort": "medium"},
```